**Q: Deleting promos feels pointless because the same stores just send more. Is Claude in Chrome limited to deleting?**

No. For senders that keep filling your inbox, you can ask Claude in Chrome to unsubscribe you instead of just deleting their messages. This works well as a follow-up once Claude has scanned your Gmail inbox and shown how many emails came from each sender, because you can set a threshold based on those counts. A follow-up prompt could read:

```
For the retailers with more than 15 emails, go through and unsubscribe me instead of just deleting. I don't want to continue receiving these messages.
```

The figure of 15 is an example, so choose whichever cutoff suits your inbox.